# Questions and answers: configuration, schedules and storage in Zoom Team Chat samples

These answers follow the Team Chat samples reference of the Zoom plugin in Anthropic's knowledge-work-plugins repository.

**Where do the samples keep credentials?**
All of them use `.env` files of similar structure, according to the reference. Five variables cover authentication: `ZOOM_CLIENT_ID`, `ZOOM_CLIENT_SECRET`, `ZOOM_BOT_JID`, `ZOOM_VERIFICATION_TOKEN` and `ZOOM_ACCOUNT_ID`. Keys such as `ANTHROPIC_API_KEY` and `UNSPLASH_ACCESS_KEY` apply when a third-party API is involved. The server settings are `PORT=4000` and `NODE_ENV=development`.

**How does a bot post on a timer?**
zoom-erp-chatbot-sample, which integrates Enterprise Resource Planning data, uses the `node-cron` package. The expression `0 9 * * *` fires daily at 9 AM. The job fetches a report and posts it with a "View Details" button.

```javascript
const cron = require('node-cron');

// Daily report at 9 AM
cron.schedule('0 9 * * *', async () => {
  const report = await getERPReport();
  
  await sendChatbotMessage(channelJid, accountId, {
    head: { "text": "Daily ERP Report" },
    body: [
      { "type": "fields", "items": report.fields },
      {
        "type": "actions",
        "items": [
          { "text": "View Details", "value": "view_report" }
        ]
      }
    ]
  });
});
```

**What does a sample database schema look like?**
The image search bot unsplash-chatbot defines two tables. `users` has an integer primary key `id`, a `zoom_user_id` declared TEXT UNIQUE and a TEXT column `preferences`. `searches` has its own integer primary key `id`, an integer `user_id` that references `users(id)` as a foreign key, a TEXT `query` and a DATETIME `timestamp` that defaults to CURRENT_TIMESTAMP.